**Reading the stream when a turn is cut short**

A client watching a redirected Claude Managed Agents (beta) agent sees a set order of events after the interrupt is applied. Its own `user.interrupt` shows up on the stream, a `session.status_idle` event ends the interrupted turn, and the agent begins a new turn from the follow-up `user.message`. The idle event might not arrive if a running workflow run keeps the session `running`. The stop reason alone can't distinguish this case from normal completion, since both set `stop_reason.type` to `end_turn`.